What does a subagent add to this session's cost? Which jobs justify delegating, and which do not? How should a subagent be briefed once it is started? When Claude Fable 5.2 delegates more than tasks need, the subagent tool's description is the place to answer those three questions. No single wording suits every harness, so each developer fits the text to their requirements and adjusts the points at which it calls for delegation.